**Clear owners, agents included**

"Clear owners, agents included" is a readiness check from the Claude Academy course "Building Effective Human-Agent Teams." It asks a team preparing for multiplayer AI, where AI agents take part in the team's work, to write down who owns what. The written record covers agents as well as people. The check matters because work gets duplicated when roles are not clear.